Fatima's customers say that her agent-powered reports take too long. She has been wrapping the whole run in a stopwatch timer, which gives her one total and no figures for the individual lines of work inside a session on Amazon Bedrock.

Claude's beta Managed Agents API on Amazon Bedrock gives timing at the thread level. In the example response of List Session Threads (`GET /anthropic/v1/sessions/{session_id}/threads`), the thread has a `stats` object with three figures:

```json
"stats": {
  "active_seconds": 0,
  "duration_seconds": 0,
  "startup_seconds": 0
}
```

All three are zero in the example. Fatima lists a slow session's threads and logs `active_seconds`, `duration_seconds` and `startup_seconds` next to each thread's `id`, which lets her compare threads. The example's separate `usage` object also has a field named `active_seconds`, so she labels her columns with the full path.